**Registering your tools with Claude**

Defining a custom tool in the Claude Agent SDK is only the first step, because Claude gets the tool once it is registered. Registration means placing it in an MCP server that lives inside your application's own process, then handing that server to `query()` through `mcpServers` (written `mcp_servers` in Python's `ClaudeAgentOptions`). The function that builds the server is `create_sdk_mcp_server` in Python and `createSdkMcpServer` in TypeScript.

```python
from typing import Any
from claude_agent_sdk import tool, create_sdk_mcp_server, ClaudeAgentOptions

@tool("double", "Double a number", {"value": float})
async def double(args: dict[str, Any]) -> dict[str, Any]:
    return {"content": [{"type": "text", "text": str(args["value"] * 2)}]}

math_server = create_sdk_mcp_server(name="math", version="1.0.0", tools=[double])
options = ClaudeAgentOptions(mcp_servers={"math": math_server})
```